**`--bare` as the recommended mode for automation**

`--bare`, the Claude Code flag that skips auto-discovery of configuration such as hooks, skills, and CLAUDE.md, is the recommended mode for scripted calls and SDK calls. The recommendation has a condition: the call must not need hooks, since hooks don't run in bare mode. Bare mode is not yet the default for the non-interactive `-p` flag, but it will become the default in a future release.